An integration test for a podcast-transcript tagging agent asserts what happens when nobody configures approvals. The developer wrote it against the Claude API and now needs the expected values for a second run on Amazon Bedrock.

In Claude Managed Agents (beta), a permission policy controls when an enabled tool runs, and the defaults differ between the two platforms. In the API, the agent toolset defaults to `always_allow` and MCP toolsets default to `always_ask`. On Amazon Bedrock, a request that omits the policy for either kind of toolset gets `auto`, meaning the server determines whether to allow the call, deny it or ask. Where `auto` isn't available, the toolset falls back to `always_ask`, and each call waits for approval.

The Bedrock test should therefore expect `auto` or that fallback. Sending an explicit policy removes the dependence on defaults.